The redirect URI that an administrator normally registers for terminal login to a self-hosted Claude Managed Agents server is `http://127.0.0.1/callback`. Some identity providers need another URI. In that case developers add the corresponding `-listen` flag to `cma-server-admin login`, for example `-listen localhost:0` for Microsoft Entra ID's `http://localhost/callback`. The command has further flags, and adding `-h` lists them:

```bash
./cma-server-admin login -h
```